# Enumerations, casing and asset keys in TRES rollup rules

A rollup rule in TRES Finance collapses many similar sub-transactions into a single entry per interval. The tres-rollup-rules skill of the TRES Finance plugin for Claude Code describes the values such a rule accepts. Several are GraphQL enums, which appear in a query without quotation marks.

`interval` takes `DAY` or `MONTH`. Direction is expressed by `balanceFactor`: `INFLOW` is incoming and counts as +1, while `OUTFLOW` is outgoing and counts as -1. `platform` is written in uppercase, for example `ETHEREUM`, `BASE`, `SOLANA` or `BITCOIN`. The optional `subtxType` is a value of the `FinancialAction` enum, such as `REWARD`, `NATIVE_TRANSFER` or `TOKEN_TRANSFER`, or it is null. Gas and fee rollups leave it null and rely on `fees: ONLY`.

Platform names change case with their position in the API. Query filters use lowercase, as in `asset(platform: "ethereum")`. Mutation inputs use the uppercase enum, as in `rule.platform: ETHEREUM`. Values that queries return are uppercase as well.

Lowercase appears again inside `assetId`, which holds the asset key in the form `<platform_lowercase>_<identifier>`. Native tokens have the keys `ethereum_native`, `base_native` and `solana_native`. An ERC-20 token is identified by its address, so USDC on Ethereum is `ethereum_0xa0b86991c6218b36c1d19d4a2e9eb0ce3606eb48`. A single rule can therefore hold `ETHEREUM` as its platform and `ethereum_native` as its asset. When a key is not already at hand, this query looks it up:

```graphql
query AssetKeys { asset(key_In: ["ethereum_native"]) { results { key identifier platform symbol name parentPlatform } } }
```